**Q: I'm new to the Claude Console. What does the Claude Code dashboard show, and can finance use its spend number as our bill?**

Don't treat it as the bill. Spend figures in the Console's Claude Code dashboard are estimates meant for analytics, and the Cost page is where actual costs are shown.

For API customers, the dashboard at platform.claude.com/claude-code displays these metrics:

* **Lines of code accepted**: lines added or removed by the Edit and Write tools in accepted edits
* **Suggestion accept rate**: the share of Edit, Write, and NotebookEdit permission decisions that were approvals
* **Active users** and **Sessions**: daily counts of each
* **Spend**: daily API costs in dollars